**Knowing the answer but not the wording**

A freelance illustrator named Priya has to tell a client that Friday's deadline won't work but Tuesday will. She already knows the content of the message. What slows her down is turning it into a finished email that still sounds like her.

With the Fyxer plugin for Claude, she doesn't have to compose the email herself. The plugin's Claude marketplace listing describes the process this way: "Describe what you want to say and get a reply drafted in your voice, ready to send."

Priya's part is therefore the description, for example, "Say I can't deliver on Friday but can on Tuesday." What she gets back is a reply drafted in her own voice and ready to send. Among Fyxer's eight listed tools, one is named `draft_email`.